**Q: How do I tell when Zoom's raw data stream starts or stops?**

Override `onRawDataStatusChanged` in your `IZoomVideoSDKRawDataPipeDelegate`, the Zoom Video SDK interface that receives raw video. The callback reports a `RawDataStatus` value. The `RawVideoCapture` class in the Zoom plugin's Raw Video Capture example for Windows checks only for `RawData_On`, which it treats as raw data having started. Any other status is treated as raw data having stopped. In the example the handler only prints a message in each case:

```cpp
void RawVideoCapture::onRawDataStatusChanged(RawDataStatus status) {
    if (status == RawData_On) {
        std::cout << "Raw data started" << std::endl;
    } else {
        std::cout << "Raw data stopped" << std::endl;
    }
}
```